**Q: I granted ten repos to Claude Tag at the workspace level. Can I give one channel a smaller bundle so it only sees two of them?**

No. In Claude Tag (Claude working in your team's Slack), narrower scopes only ever add. An access bundle, which is a named set of connections, repository grants, domains, plugins, and instructions, adds its repositories on top when it is bound to a workspace or channel. Your ten-repository grant is therefore a floor, as is any grant for all of Slack, and that channel still sees all ten. Keep the broad grants small and add repositories per channel. The real ceiling sits upstream of any bundle: it is the repository selection of the Claude GitHub App installation on github.com.